A build engineer named Tomás moves an agent sandbox setup onto a CI runner that has Docker installed, yet the service that manages sandboxes tries to use a cluster and gets refused. He is running the `openshell/` demo from anthropics/claude-quickstarts. The NVIDIA OpenShell gateway's log shows `Using compute driver driver=kubernetes`, then `sandboxes.agents.x-k8s.io is forbidden`.

His runner is itself a Kubernetes pod, as cloud dev environments can also be. With no compute driver set, the gateway tries Kubernetes, then Podman, then Docker, and it takes `KUBERNETES_SERVICE_HOST` in its environment to mean Kubernetes.

The demo's runbook says to pin the driver in `~/.config/openshell/gateway.toml`:

```toml
[openshell.gateway]
compute_driver = "docker"
```

Setting `OPENSHELL_COMPUTE_DRIVER=docker` in the gateway's environment is the alternative. Either way Tomás then restarts the gateway, when no session is live, because a restart stops every running sandbox.